Every evening someone on Owen's operations team stares at dashboards for a food-delivery service, hoping to spot trouble. When they find a bug, they describe it in a chat thread, and it may or may not reach planning.

This is the traditional Maintain stage of the software development lifecycle (SDLC), where humans watch production for bugs. Claude Academy's AI-native SDLC playbook describes a Maintain stage in which agents monitor live deployments. When a control band (a range the live system is expected to stay within) is breached, the breach is diagnosed and written back into the loop as a new `intent.md`. That file is the human-readable, machine-actionable record the Plan stage uses to capture pain points. On Owen's team, a production problem would become input to the next round of planning instead of a loose chat message.